A birdwatching journal builds long prompts out of a season's worth of sightings, and its developer has been sending each prompt to Claude once as a trial run just to see how big it was. The trial run isn't needed. The Claude API has a token counting endpoint, the `messages/count_tokens` method, which reports a message's size before the message is sent to Claude. It accepts the same structured inputs used to create a message, and its response holds the total number of input tokens, the units in which Claude measures a request's input.

The developer can pass the season's prompt to `messages/count_tokens` and read `input_tokens` from the result. That figure is an estimate. In some cases, the number of input tokens actually used when the message is created might differ by a small amount, so the journal should leave a little room under any size threshold it enforces.